Managed Agents tracing through OpenTelemetry applies to all Claude models on each platform where it is available: the Claude API, Claude Platform on AWS, and Claude Models on Google Cloud (Anthropic managed). OpenTelemetry is a vendor-neutral standard for traces, and it represents a session as spans, or recorded steps, including one for each Sessions API request and a turn span for each agent turn. None of the three platforms narrows this support to a subset of models.